Since traffic to the membership server now arrives over an encrypted private link, a climbing-gym developer proposes deleting the server's login check as redundant.

The check should stay. An MCP tunnel on Claude Platform (research preview) carries encrypted traffic to your Model Context Protocol (MCP) server, but it does not authenticate to that server. OAuth on each MCP server is its own security layer, protecting against unauthorized use of MCP tools by authenticated tunnel traffic, and configuring it is your organization's responsibility.

When the membership server requires OAuth or a bearer token, the developer supplies it exactly as for any other MCP server, independently of the tunnel. In a Messages API request, that means the MCP connector's `authorization_token` option for `mcp_servers`. The same separation of transport and server authentication applies when Claude Managed Agents use the tunnel.